Code execution on the Claude API runs code in a sandbox, which improves model capability and token efficiency. Since February 17, 2026, it has been free when used with the web search tool or the web fetch tool. The free usage depends on that pairing: standalone use of code execution, without either web tool, has its own pricing.